A telecom operator's project plan for an internal network-ticket triage tool has a gap labeled "wait for Anthropic." The developer treats it as idle time and intends to watch only his inbox.

The gap is the review of the company's Enterprise Frontier Safeguards (EFS, in beta) application, which can take several weeks, and there is work to do during it. A company that plans to accept the EFS terms should prepare for the program requirements now, because meeting them can take time. Approval only makes the company eligible; EFS isn't on until the terms are accepted and a workspace is set up.

He should also visit the application's page in Anthropic's Verification Portal. It shows when to expect a decision, and it lists anything that the company needs to answer or try again.